**Decision guide: a refresh or code exchange failed when signing in with Claude**

For apps that use signing in with Claude, a Beta Service, a token error has to be read together with the request that produced it. A code exchange trades an authorization code for tokens, and a refresh trades a refresh token for new ones.

If a **refresh** failed, branch on the error:

* `invalid_grant` means that the refresh token has expired or has stopped being valid. Have the person sign in again.
* `invalid_scope` means that the refresh requested a scope outside what the person approved. Send it again without `scope`, or with approved scopes only. This differs from `invalid_scope` at the pushed authorization request (PAR) or token endpoint for a scope that isn't allowed for the app. That case is solved by turning the scope on from the **Permissions** tab or by not requesting it.
* `invalid_client` has two candidates. The client assertion may have failed, or **Offline access** may be off on the app's **Permissions** tab. When the setting is the cause, turn it back on, and refresh tokens that were still valid work again.

If a **code exchange** failed with `unauthorized_client`, ask whether **Offline access** was turned off after the person approved a request that included `offline_access`:

* If it was, re-enable **Offline access** and resubmit the same code before it expires. This refusal leaves the code unspent.
* If the cause is anything else, contact your Anthropic account team.